**Surely only beginners under-test their prompts? Our team builds serious applications with Claude, so I doubt this applies to us.**

It applies to experienced teams as well. Testing a prompt only once, or a few times with a tweak for a corner case or two, is a common trap for engineers in general. It is natural to write a prompt for a serious application and still not test it thoroughly enough.

The cause is that developers tend to underestimate how many edge cases real users will encounter, so a handful of good results feels sufficient. The more systematic alternative is to run the prompt through an evaluation pipeline, which scores it on a broader range of test cases and gives you objective metrics to iterate on.